# Can an archived project tag key still be fetched?

Yes. Archiving a project tag key does not put it out of reach of the Claude API: given its ID, the key can still be read. The call that does this, for archived and unarchived keys alike, is Get Project Tag Key:

```
GET /v1/organizations/apps/project_tag_keys/{project_tag_key_id}
```

Tag keys are defined by the organization in claude.ai. Reading them this way is a beta capability for eligible Claude Enterprise organizations, and it requires the header `anthropic-beta: ce-project-tags-2026-10-09` plus an organization-level Admin API key holding `read:project_tags`.